**How does the Cookbook's RAG guide decide whether a final answer is right?**

*Q: I'm setting up evals for a retrieval augmented generation app and want to copy the approach in the Claude Cookbook RAG guide. Who grades the final answers, and what does a grade look like?*

A second model acts as judge. In the Retrieval Augmented Generation guide, published July 2, 2024, the end-to-end evaluation covers 100 questions, and for each one the judge compares the pipeline's Generated Answer with a reference Correct Answer. It writes its reasoning inside `<explanation>` tags and a verdict of `true` or `false` inside `<is_correct>` tags:

```
<content>
<explanation>The Generated Answer is correct. ...</explanation>
<is_correct>true</is_correct>
</content>
```

Claude 3.5 Sonnet was the judge in the recorded run, with Claude 3 Haiku generating answers. A full run takes a while and may hit rate limits, depending on your usage tier.